**An MCP App link fails with no modal shown**

An MCP App running in Claude on the web or in Claude Desktop may get back `isError: true` for a link even though the user never saw a confirmation dialog. One cause is a pending approval request: during that wait, Claude is able to turn down the app's `ui/open-link` request without displaying the **Open external link** modal. The error value therefore doesn't prove that the user dismissed anything.